Wendell runs a criminal defense clinic. He has firm opinions about when students need his approval, no opinion yet on reading levels, and little patience for questions he can't answer today. The build-guide skill, run as `/legal-clinic:build-guide` in the legal-clinic plugin of Anthropic's claude-for-legal repository, allows for that. It tells Claude to walk through the guide checklist at the start of the interview, so the supervisor knows what is coming and can flag which items they already have strong views on and which they want to think through.

Any item the supervisor waves off is skipped. The practice-area guide then records it with this note: "not specified — skill uses defaults." Wendell flags sign-off as settled in his mind, waves off reading level, and his finished guide carries that note for the item he skipped.